A user drafting a board consent for a major one-off action, with no request to have it signed the same day, meets an "Outside counsel review recommended" flag but not a hard stop, and the normal drafting flow continues. The point of the automatic flag is to make the user think about whether a precedent-adapted draft is enough for this particular action; going ahead remains open to them. This is how the written-consent skill of the corporate-legal plugin, in Anthropic's anthropics/claude-for-legal repository, is designed to treat such actions.